Managing Claude's browser extension for a whole organization takes a Team or Enterprise plan and an account with the Owner or Primary Owner role. After signing in with that account, the owner opens claude.ai/admin-settings/browser-extension. That address is the Organization settings > Claude in Chrome page, home of the admin controls for Claude in Chrome.